A retail analytics agent lets Claude write code that calls the team's `query_sales` tool. The developer's handler replies to every slow call with a placeholder marked `status: "running"`, and she wants to know whether calls from that code can be handled the same way.

They can't. On the Claude API, programmatic tool calling is the feature in which Claude's code calls an application's tools. A `tool_use` block whose `caller` field names code execution came from that code. Async tools, which allow a running result followed by a later one, don't apply to such a call, so the application must answer it with a final result.

Her handler should read `caller` before it chooses a reply. The same `user` message may still carry a late result of a different call, for example the outcome of an async forecast job that Claude called directly earlier in the conversation.